A security tooling team on the US West Coast relies on a laptop's timer job to start its weekly research agent. Whenever the laptop is closed on Monday morning, the brief never arrives.

A Claude Managed Agents deployment carries its own recurring schedule. The `schedule` block in the deployment YAML takes `type: cron`, an `expression` in cron syntax, and a `timezone`. The Field monitor quickstart, which writes a weekly digest of software blog posts, uses these values:

```yaml
schedule:
  type: cron
  expression: "0 9 * * 1"
  timezone: America/Los_Angeles
```

The expression `"0 9 * * 1"` means minute 0 of hour 9 on day 1 of the week, so the deployment runs Mondays at 9:00 in the `America/Los_Angeles` timezone. The team can copy this block into its deployment unchanged and retire the laptop job.